A department head notices that a math check Claude built for her team never says which textbook or study its ideas about student errors came from, and that the problems match nothing she recognizes word for word. She asks whether something was left out by mistake. For checks built with the `k12-check-for-understanding` skill in Anthropic's k12-teacher-skills repository, this follows an explicit instruction. The copyright rule in the skill's math reference file tells Claude: "never reproduce retrieved problem text, contexts, or teacher notes verbatim, and never name the curriculum, publisher, or research source."

So three kinds of retrieved material are not to be copied word for word, and three kinds of origin are not to be named. The academic standard is handled differently: the check's `Standard` row quotes the retrieved standard statement verbatim, with its code.